Storing channel memory and session transcripts is something Zero Data Retention (ZDR) doesn't permit, which is why an organization under ZDR can't use Claude Tag, the product that puts Claude in a team's Slack channels. Two other settings block it too: a customer-managed encryption (CMEK) policy, and the HIPAA configuration for Claude Code (local mode) and Cowork (local mode). Having any one of the three makes Claude Tag unavailable, even on a Team or Enterprise plan.